An export of Claude usage that breaks on its sixth page may have outlived its cursor. In the beta Usage and Cost Analytics API, a curl loop resends identical parameters plus `page=<next_page>` for as long as `has_more` is true, and an SDK iterator pages for you. If the data refreshes partway through, the cursor expires for either kind of client, and the export has to restart from page one. The status that announces this is HTTP 410.